**Q: I gave Claude our color palette to build a design system, and the result doesn't feel like us at all. I thought exact specs were the best input. What should I change?**

Add real examples alongside the specs. A finished landing page or marketing site tells Claude more about your brand's feel than a color palette alone. A Claude design system captures typography, components, and layout patterns as well as colors, and Claude extracts all of them from the assets you provide. It also helps to iterate: when the first extraction doesn't capture your brand well, try uploading additional or different assets. Design systems are in beta on Pro, Max, Team, and Enterprise plans.